**How tool input arrives when streaming**

With streaming turned on in the Claude Messages API, the input for a tool call comes as fragments of a JSON string. A call with a `location` argument might deliver a piece that breaks off partway through the city name:

```json
{"type": "input_json_delta", "partial_json": "{\"location\": \"San Fra"}
```

These fragments are the deltas of the `tool_use` block's `content_block_delta` events. The fragment sits in `partial_json`, and the delta's type is `input_json_delta`.